The Admin API member sign-out endpoint (`POST /v1/organizations/users/{user_id}/sign_out`, beta for Claude Enterprise organizations) has no separate rate limit. It falls under the limit that Admin API endpoints share. When the organization is over that limit, the endpoint returns 429, and the `retry-after` response header says when to retry.